# Code Review: A Greeting Script Using the Anthropic SDK for Ruby

A teammate submitted this script, which calls the Claude API through the Anthropic SDK for Ruby:

```ruby
require "bundler/setup"
require "anthropic"

client = Anthropic::Client.new(api_key: ENV["ANTHROPIC_API_KEY"])

reply = client.messages.create(
  max_tokens: 1024,
  messages: [{content: "Hello, Claude"}],
  model: Anthropic::Model::CLAUDE_OPUS_5_6
)

puts(reply.content)
```

**Client construction: correct.** `Anthropic::Client.new` is how this SDK creates a client, the object through which requests are sent.

**The `api_key` argument: optional cleanup.** Passing `ENV["ANTHROPIC_API_KEY"]` repeats what the SDK already does. When `api_key` is left out, the client defaults to the `ANTHROPIC_API_KEY` environment variable. Keeping the argument is valid and shows readers where the key comes from, and dropping it gives a shorter line:

```ruby
client = Anthropic::Client.new
```

**The `messages` argument: please change.** This argument takes an array of hashes, and each hash has a `role` key and a `content` key. The submitted hash has `content` but no `role`. For text written by the person using the script, the role is `"user"`:

```ruby
messages: [{role: "user", content: "Hello, Claude"}]
```

**The `model` argument: approved.** The SDK lets the model be named with a constant from the `Anthropic::Model` namespace, and `Anthropic::Model::CLAUDE_OPUS_5_6` is one of those constants.

Requested before merge: add `role: "user"` to the message hash. Removing the explicit `api_key` is left to the author.